Inside a VPC, the hostname `aws-external-anthropic.us-east-2.api.aws` can resolve to an interface endpoint, so that SDK and cURL calls to Claude Platform on AWS keep their usual base URL. This depends on the endpoint having private DNS enabled. The endpoint belongs in the workspace's AWS region, here `us-east-2`, and is created with the service name `com.amazonaws.us-east-2.aws-external-anthropic`. The AWS service behind this arrangement is AWS PrivateLink.